**Blank model, region and speed columns**

Every row in Arjun's export shows nothing for model, region, speed or context size, though his law firm's staff clearly used Claude.

In the legacy Claude Enterprise report `GET /v1/organizations/analytics/user_cost_report` (scope `read:analytics`), four fields are null unless that dimension is in `group_by[]`: `context_window`, the pricing tier (`0-200k` or `200k-1M`); `inference_geo`, the inference region (`global` or `us`); `model` (for example `claude-opus-5-5`); and `speed`, the inference mode (`fast` or `standard`).

```bash
curl -G https://api.anthropic.com/v1/organizations/analytics/user_cost_report \
    -H 'anthropic-version: 2026-10-21' \
    -H "Authorization: Bearer $ANTHROPIC_API_KEY" \
    -d 'starting_at=2026-09-01T00:00:00Z' \
    -d 'group_by[]=model' \
    -d 'group_by[]=inference_geo'
```

Some nulls remain after grouping. Code execution rows can have a null `context_window` or `model`, and some flat fees have a null `model`. Rows with no region set have a null `inference_geo`; the filter `inference_geos[]=not_available` matches them. New integrations should use `GET /v1/organizations/analytics/cost`.